A platform engineer at a publishing house wrote a script that turns down unwanted connectors. One run came back with HTTP status 503, and she needs to know whether anything happened or whether the call failed outright.

The error code she sees is `block_not_recorded`, from the Connector Request Blocks part of Anthropic's beta organization API. It signals a half-finished operation: the members waiting on the connector were denied, but the Connector Request Block, the organization's block on that directory connector, could not be recorded. The error's `details` field is a `BetaBlockNotRecordedErrorDetails` object containing the code:

```
error_code: "block_not_recorded"
```

The fix is to repeat the request, which finishes the job. Her script can check for this code on a 503 and send the same request again, since the denials went through but the block itself is still missing.